Result passing and shared files are the two means by which agents in a Claude Managed Agents workflow run (beta) build on each other's work. A workflow run is the execution of a program that the session's agent wrote to run many agents. Every agent returns its result to the program, which can pass that result on to another agent. In addition, the run's agents work with the same files, in the session's sandbox.